A small agency has just signed its sixth client, and account lead Marisol needs to plan the search analysis. She wants to be clear about which data the client has approved, who may use it, and how to keep it apart from other clients' data.

The `agency-data-scope-register` skill fits this planning step. It is part of SEO Toolkit & AI Visibility - Automations.app, a plugin in the Claude marketplace on claude.com. According to the plugin's listing, the skill plans client search analysis with verified owner permissions and separate datasets, which are the two points Marisol is concerned about.

The listing names five inputs, so she gathers these first:

- client-approved sources
- exact properties
- user roles
- use purpose
- retention rules

With those collected for the new client, she has the stated inputs for the skill.